**Our blended gross margin slipped and I suspect we just sold more of the lower-margin product. How would Anthropic's finance plugin test that?**

The plugin's variance-analysis skill uses rate/mix decomposition, meant for blended rates across segments with different unit economics. With i standing for each segment:

```
Rate Effect = Sum of (Actual Volume_i x (Actual Rate_i - Budget Rate_i))
Mix Effect  = Sum of (Budget Rate_i x (Actual Volume_i - Expected Volume_i at Budget Mix))
```

Its gross margin example has Product A at 60% and Product B at 40%. A budget mix of 50% A and 50% B gives a blended 50%, while an actual mix of 40% A and 60% B gives 48%, so mix explains 2pp of compression. The skill asks that qualified financial professionals review results before reporting.